**`ReadResourceRequestParams` in MCP**

`ReadResourceRequestParams` defines the parameters of a `resources/read` request, the call a client uses to read a specific resource URI, in the Model Context Protocol (MCP) 2026-07-28 schema. It has two required fields, `_meta` and `uri`, and two optional fields, `inputResponses` and `requestState`.

```ts
interface ReadResourceRequestParams {
  _meta: RequestMetaObject;
  inputResponses?: InputResponses;
  requestState?: string;
  uri: string;
}
```

`uri` and `requestState` are strings, `_meta` is a `RequestMetaObject`, and `inputResponses` is of type `InputResponses`.